**One header out of three is enough**

A single beta value satisfies the Messages API when a request uses a private Model Context Protocol server through MCP tunnels on Claude Platform (research preview). The header is mandatory, but the developer has three accepted choices: `mcp-client-2025-11-20`, `mcp-client-2026-09-15` or `mcp-client-2026-11-21`. This Python SDK call picks the last of them:

```python
client = anthropic.Anthropic()

response = client.beta.messages.create(
    model="claude-opus-5-6",
    max_tokens=1000,
    messages=[{"role": "user", "content": "Use the hello tool to greet the team."}],
    mcp_servers=[
        {
            "type": "url",
            "url": "https://echo.YOUR_TUNNEL_DOMAIN_HERE/mcp",
            "name": "echo",
        }
    ],
    tools=[{"type": "mcp_toolset", "mcp_server_name": "echo"}],
    betas=["mcp-client-2026-11-21"],
)
```